Who can switch the Security posture page in claude.ai off and back on, in addition to viewing it, attesting, and clearing attestations? That complete set of abilities belongs to three sources of access. A member has it by being an **Owner**, by being a **Primary owner**, or by holding a custom role with **Owner access**. The three are equal on this page, so each permits all four actions.